**Q: New to Claude Managed Agents here. I have a CSV on my laptop that the agent should work on. How do I get it to Anthropic from Ruby, and what do I keep afterwards?**

Upload it with `client.beta.files.upload` from the `anthropic` gem, passing the local path as a `Pathname`:

```ruby
require "anthropic"
require "pathname"

client = Anthropic::Client.new
file = client.beta.files.upload(file: Pathname("data.csv"))
puts "File ID: #{file.id}"
```

Keep `file.id`. That value is the file ID, and it is how you refer to the CSV when you mount it in a Managed Agents session. Mounting is a second step: the ID goes into the `file_id` field of a `type: "file"` entry in the `resources` array that you pass to `client.beta.sessions.create`.